**`signature_delta` closes out a streamed update**

`signature_delta` is the delta that follows the text of a streamed progress update (Claude API beta; a `thinking` block with Claude's note before a tool call, on models such as Claude Opus 5.5). The block opens with empty `thinking` and `signature` fields, `thinking_delta` events fill in the text, and the signature arrives before the tool call's block opens:

```sse
event: content_block_delta
data: {"type":"content_block_delta","index":1,"delta":{"type":"signature_delta","signature":"Es8CCkYICxIM..."}}
```

With `display: "updates"` (beta `thinking-display-updates-2026-08-18`), treat the block as an update once a delta has text. Several seconds of pause ahead of it is normal.